Status 404 with a resource or resource type named in the message is the Claude Compliance API's way of saying that the ID in the path does not exist or was already deleted. Deletes through this API are permanent, so for an ID seen before, the content is usually gone. A Compliance API delete call or a retention policy removed it; for a file or artifact, a user may instead have deleted its chat in claude.ai. Exceptions exist, including files and projects in the new projects experience.